Two guards keep a caching loop correct when Python code uses the Claude API's beta tool runner to turn on prompt caching for tool output. One asks for results only on turns that stopped with `"tool_use"`, and the other skips editing while the variable is still `None`. Past those guards, the user-role dict's `"content"` list is scanned for `"tool_result"` blocks, each is marked ephemeral, and `append_messages` records the edit. The dict itself comes from `generate_tool_call_response()`.

```python
runner = client.beta.messages.tool_runner(
    model="claude-opus-5-6",
    max_tokens=1024,
    tools=[search_documents],
    messages=[{"role": "user", "content": "Search for information about tide tables"}],
)

for message in runner:
    tool_response = None
    if message.stop_reason == "tool_use":
        tool_response = runner.generate_tool_call_response()
    if tool_response is not None:
        for block in tool_response["content"]:
            if block["type"] == "tool_result":
                block["cache_control"] = {"type": "ephemeral"}
        runner.append_messages(message, tool_response)
    print(message.content)
```